A developer runs a homemade agent loop on the Messages API that cleans up spreadsheet data. She wants a firm dollar ceiling and looks for a request field that stops the job at $3.

Claude Platform has two budget features, and they differ in kind. Session budgets belong to Claude Managed Agents (beta). They are hard caps in US dollars, written in cents, on a single session, and the platform enforces them. They are not available on the Messages API.

The Messages API alternative is task budgets. These are counted in tokens and are advisory: the model uses them to self-regulate within one agentic loop.

If guidance in tokens is enough, she can stay on the Messages API with a task budget. For an enforced dollar limit, she creates a Managed Agents session with a `budget` whose `max_list_cost` is `{"amount": "300", "currency": "USD"}`.